Working from a train with patchy Wi-Fi, Omar switches models in the Desktop app, which runs the Claude Code CLI for him. After a pause he sees:

```text
Couldn't confirm model "claude-sonnet-5" with the API, so the model was not changed. Try again, or run /model to see available models.
```

The message reports a missing answer rather than a rejection. Claude Code sent a request to confirm the model ID with the API endpoint and heard nothing back within 15 seconds. This error appears for switches made through the Agent SDK `setModel()` method or through an app such as the Desktop app. His session keeps the model it was already using.

Omar's first step is to switch to the model again. If the switch keeps failing, he should check that Claude Code can reach his API endpoint.